**Q: I'm installing the MCP tunnel Helm chart. Must the tunnel already exist before I start?**

It doesn't have to. For MCP tunnels on Claude Platform, a research preview feature that connects a workspace to private Model Context Protocol (MCP) servers, the Helm chart includes a setup hook that can create the tunnel for you during install. If you prefer to have it ready beforehand, there are two other routes: create it in the Claude Console, or create it through the API. Whichever way you pick, a tunnel is a prerequisite, along with a way for the stack to authenticate to the Tunnels API.